# Diagnosing a Claude Managed Agents webhook that never arrived

You expected an event from Claude Managed Agents (beta, Claude API and Claude Platform on AWS), and your server logs show nothing. Ask these questions in order.

**1. Does that action emit an event?** Some actions are silent. Re-archiving a memory store that is already archived produces no `memory_store.archived`. Individual memories and memory versions emit no webhook events, even when the deletion of their store cascades to them. In that case one `memory_store.deleted` event is the whole signal, and it is final because nothing remains to fetch. The opposite surprise also occurs: `memory_store.created` fires when you create a store and also when an Anthropic-operated process clones one of your stores.

**2. Was the endpoint subscribed at the time?** Delivery goes only to endpoints subscribed to the event's type when it is emitted. A later subscription brings nothing from the past.

**3. Was the endpoint disabled?** Look at its `disabled_reason`. Anthropic sets an endpoint to `disabled` when it returns a `3xx`, when its URL resolves to a non-public IP address at connection time (`auto-disabled: endpoint URL resolved to an invalid address`, effective immediately), or when deliveries fail continuously for a sustained period. Resolve the cause and re-enable the endpoint in Console, unless you have already replaced it with a new one. Events emitted during the disabled stretch are not replayed.

**4. Did every attempt fail?** After the final failed attempt, the event is dropped with no queue and no notice.

In cases 2 through 4, the event will not come back. List or fetch the resource through the API to learn its current state, and make that reconciliation routine if your application must see every transition.